Players of a text adventure game complain about waiting for the narrator's replies. The developer wants the narrator agent to respond quicker and is tempted to flip the same option on for every agent.

In self-hosted Claude Managed Agents, an agent requests fast mode by setting `speed` to `"fast"`; in C# and Go the field is `Speed`. The field should be left out unless two things are both true. First, your server must accept fast mode for the agent's model, or saving the agent fails with `fast speed not supported for model`. Second, your inference provider, the service answering model calls, must serve that model in fast mode.

The second condition is easy to miss, since a successful save doesn't prove it. When the provider doesn't serve the model in fast mode, the agent can be saved, but its turns can fail. The developer should confirm both conditions for each model.